Claude for Teachers allows only one open organization application per email domain at a time. Because of this limit, a US K-12 district should coordinate internally so that the right person applies. That person should be an administrator who can accept the K-12 terms on behalf of all district staff. Applicants who run into issues with an application can contact Support.